Will switching Claude on in an approved Slack channel wipe the instructions or model already configured there? It won't: a channel that was set up earlier keeps its other settings. The way to switch Claude on is to set up the channel through the Claude Tag API, a beta that only Claude Enterprise organizations can use, and pass `true` for the setting named `enabled`. Developers working in C# or Go will find that setting spelled `Enabled`.